"Exempt the tunnel client" is what to pick when a TLS-intercepting forward proxy can't be trusted with both tokens of a Claude Enterprise MCP tunnel, since inspecting all connections is ruled out in that case. The exemption hides the connect token, and the proxy sees only the setup component's requests and its setup token. There are two costs. Two hostnames need an exemption, and the exempt connections carry no Tenant Restrictions header, so Tenant Restrictions don't apply to them.